`$ref` is the JSON Schema keyword that points at another schema, and JSON Schema 2020-12 allows its value to be an absolute URI. The Model Context Protocol (MCP) 2026-07-28 restricts it: implementations MUST NOT automatically dereference a `$ref` that resolves to a network URI. A relative value counts too, such as `address.json` under an `https:` `$id`:

```json
{
  "$id": "https://example.com/person.json",
  "type": "object",
  "properties": {
    "address": { "$ref": "address.json" }
  }
}
```

If validation fails because an external `$ref` stays unresolved, the schema SHOULD be rejected rather than silently treated as permissive.